Financial, often irreversible failures are the reason a commerce agent cannot rely on prompt instructions alone for safety: a single injection or a single bad sample can cause a prompt rule to be skipped. The remedy is to write each rule in code, define it once so all runtimes share it, and apply it to the consumer agent and the merchant agent alike, with the prompt serving only as the starting point. Ali Shazal and Matthew Koen set out this position, that enforcement lives in the harness, in Anthropic's September 2, 2026 guide to commerce agents.